**After I updated our Claude Tag allow entry so Claude could POST, it lists only `POST`. Where did `GET` go?**

Your list overwrote it. When you update a domain entry through the Claude Tag API (beta, Claude Enterprise organizations only), each list in the request replaces the stored one rather than being merged into it. An allow entry starts with `GET`, `HEAD`, and `OPTIONS` by default, so adding `POST` means naming all four. This Python call restores them:

```python
client = anthropic.Anthropic()

domain = client.beta.organization.claude_tag.bundles.domains.update(
    "apr_01Tk7mWb4XcQ9dF2yLs8Vn3e",
    bundle_id="capp_011CZkZjLP1cWxj5EtMmdgbq",
    match={"methods": ["GET", "HEAD", "OPTIONS", "POST"]},
)

print(domain.match.methods)
```

Fields that you omit entirely, such as the hosts here, are left as they were.